`Drata_createControl`, `Drata_createEvidence`, `Drata_createRisk` and `Drata_createVendor` are the four create tools of the Drata plugin for Claude, as named on its Claude marketplace listing. Each takes its name from the kind of record it creates in the Drata platform: a control, evidence, a risk or a vendor. No other tool among the plugin's 24 has "create" in its name.